**Skills included in ClickHouse Best Practices**

The ClickHouse Best Practices plugin in Claude's marketplace shows these skills under "What's included":

- `chdb-datastore`
- `chdb-sql`
- `clickhouse-architecture-advisor`
- `clickhouse-best-practices`
- `clickhouse-js-node-coding`
- `clickhouse-js-node-rowbinary`

Each skill is a named component with a description of when it should be used. One of them, `clickhouse-best-practices`, shares its name with the plugin and is the skill for reviewing ClickHouse schemas, queries and configurations.